# Questions about attesting to an automatic security control

An automatic control in Anthropic's Security posture feature is evaluated by a check that compares the current value with a recommended value. These answers describe how the Compliance API reports it at `GET /v1/compliance/organizations/{organization_id}/security_posture`, where `status` is the reason and `rating` is the result. They assume that any attestation mentioned is in effect.

**What does a failing check look like with no attestation?**
The status is `failed`, when the value does not meet the recommendation, or `review`, when the value is looser than recommended. Either one is rated `failed`.

**Does accepting the risk change the rating?**
Yes. An Accepted risk attestation on a failing check yields status `failed_check_accepted_risk` and rating `passed`, and the attestation object is included. That status joins `passed` (meets the recommendation), `matches_profile` (equals it) and `exceeds_baseline` (is stricter) as the four automatic statuses rated `passed`.

**Does marking the control Completed do the same?**
The API and the page disagree here. The Security posture page shows a failing check with a Completed attestation as Passed. The API returns `failed` for both status and rating, and it uses `failed` even if the check's own result is `review`. The `attestation` field is `null`, because Completed is never shown on an automatic control.

**What happens with Completed on a check that passes?**
The check's status stands, the rating is `passed`, and `attestation` is again `null`.

**What if the check passes on the value whose risk was accepted?**
The response then hides the accepted risk. You get the status that the check gives, a `passed` rating and a `null` attestation.

**Does status `review` mean that an attestation needs renewal?**
No. It is unrelated to the attestation state `review_due`, which reports that an end date has come.